A mobile app developer notices that a folder in her Windows user directory is still readable inside the sandbox, although it is no longer among the folders meant to be shared.

Anthropic Sandbox Runtime (srt), whose Windows support is alpha, makes parts of the profile readable to sandboxed commands through its profile read grant, which places allow entries on access lists. The grant reports `staleAllow` for a path that an earlier run granted, that is no longer part of the grant, and that still carries that run's allow because it could not be removed. The path remains readable through that entry. It is not on the exclusion list, and the warning is `profile_stale_allow`.

She can find the item in `srt-win profile status` or `getWindowsProfileReadStatus()`. Nothing else is taken off an object that cannot be written, and a deny that is still wanted is never touched.